**Does behavior hold up deep into a long session?**

An agent that has accumulated a very long history still has to call tools, reason, and follow its instructions. Claude Opus 5 keeps all three consistent across its entire context window, the span of tokens available to the model. That window holds 1M tokens. The default is already the largest size available, since 1M is also the maximum for Claude Opus 5.